To save disk setup time, a DevOps contractor mounts one persistent volume into every runner she starts, so whatever the last run left behind is there after a restart. Her client is on a Team plan and uses Claude Code self-hosted environments, a public beta for Team and Enterprise plans in which runners inside the company's network execute Claude Code cloud sessions.

That shortcut should be removed before production. A self-hosted runner's filesystem should not be reused between runner restarts. The one exception is the deliberate pre-warmed checkout setup. A filesystem must never be reused across owners, and that rule has no exception. She should drop the shared volume and start each runner in a fresh container or VM that is destroyed when the runner process exits.